`history[:sent]` is the slice that a background compaction swap (beta, Claude API) overwrites in Python, where `sent` is the number of messages the compaction request held. The history grows between sending that request and using its result, so overwriting the whole list, as the regular compaction loop does, would discard the newer turns. Counting from the front avoids the loss. The assignment runs only when `summary`, the compaction response, stopped with `"compaction"`.

```python
if summary.stop_reason == "compaction":
    history[:sent] = [{"role": "assistant", "content": summary.content}]
```